By accident, the developer of a neighborhood-newsletter drafter on the Claude API left out the instruction file that describes the house style. He noticed only later, because the eval score came back almost identical to the run that included it. His plan had been to hillclimb on that file, meaning revise it round after round and keep whatever raises the score.

The near-identical scores are a warning. When an eval barely moves whether a mechanism is enabled or disabled, it is not measuring the lever the hillclimb intends to pull. This holds for a tool or a memory store just as it does for an instruction file. A properly wired mechanism shows two signs: the score drops when it is disabled, and transcripts show it engaging when it is enabled. He should confirm both before round 1.